A sample Claude Code managed settings file, with entries such as the deny rules below, is a base for an organization to adapt to its own environment.

```json
"permissions": {
  "deny": [
    "Read(.env*)", "Read(./secrets/**)",
    "WebFetch", "Bash(curl *)", "Bash(wget *)"
  ]
}
```

Every deny rule takes away some capability. Which trade-off is right depends on how the data in the repo is classified.